Prompt cache hits have fallen off in a board-game rules helper on Claude Opus 5.5. Each chat starts with a long rulebook, and the code flips the request's top-level `output_config.effort` between `high` and `low` depending on how tangled the player's question looks.

Those flips are a likely cause, since a top-level effort change between requests can invalidate all or part of the prompt cache. The preferred approach is per-message effort, a Claude API beta. The top-level value stays fixed, and the app appends an empty system message whenever the level should shift:

```json
{"role": "system", "content": [], "output_config": {"effort": "low"}}
```

Everything ahead of that message is unchanged, so the cached prefix still matches. Each request includes the `mid-conversation-output-config-2026-07-01` beta header, and the appended messages remain in place afterward.